**Q: New to this. After the fraud-detection skill in `anthropics/healthcare` finishes rendering, what files should I look for, and where are they?**

Everything the renderers produce goes into the run directory, the path held in the `$FRAUD_OUT_DIR` environment variable. Each invocation of this Anthropic skill gets its own minute-stamped directory, so earlier runs stay alongside it. Three kinds of rendered file land there. Each provider gets a packet named `provider-packet-<npi>.html`, where `<npi>` is that provider's NPI identifier, so there are as many packets as providers. The dashboard is `index.html`, and the spreadsheet is `referrals.xlsx`. They come from `render-packet.js`, `render-dashboard.js` and `render-xlsx.js` respectively.